Subtotal: For Brands, according to its Claude marketplace listing, scopes every answer to the data and access settings of the user's own team. The listing also states that queries are read-only and are subject to limits on three things: rows, response size and run time. The plugin answers questions about verified retail purchases that consumers share with a brand through Subtotal.